A customer writes to an electronics store insisting that she paid for headphones by card, and Arjun on the support desk has to find both the purchase and the money behind it. The store uses Razorpay, and Arjun wonders which lookups Claude has available.

The Razorpay plugin for Claude lists three tools for payments and three for orders:

```
fetch_payment
fetch_all_payments
fetch_payment_card_details
fetch_order
fetch_all_orders
fetch_order_payments
```

The first three are the payment tools, and the last three are the order tools. Each group has one tool named in the singular, one beginning with `fetch_all_`, and one more specific tool: `fetch_payment_card_details` among the payment tools and `fetch_order_payments` among the order tools. Since the plugin lets merchants query payments and orders through natural conversation, Arjun can put his question about the headphones to Claude in ordinary words.